Once a person or `shrink` takes a host and port away in the claude-quickstarts `openshell-policy/` demo, the profile's `revoked.txt` lists it. After that, `promote` skips the grant and a proposal for it is escalated with code `revoked`. Restoring it means deleting the line, a decision left to the user. A separate situation is that all of an agent's proposals are rejected. Among the profiles, only the demo's `hello` has proposals on, and an unlisted profile defaults to off. With `profiles.<name>.proposals` off in `agentpolicy.yaml`, the rejection code is `proposals_disabled`.